**Q: Claude Opus 4.7 is giving me superficial reasoning on hard problems. What prompt wording fixes that?**

Change the effort level before you touch the prompt. Effort, set through `output_config.effort` in the Messages API, controls how many tokens the model spends on its response. When Claude Opus 4.7 reasons shallowly about a complex problem, the recommended fix is to raise that level instead of prompting around the symptom.

Prompting has a place when latency forces you to keep effort low. In that case, add targeted guidance, for example:

```text
This task involves multistep reasoning. Think carefully before responding.
```

The decision comes down to latency. If you can accept slower responses, move up a level. If you can't, stay at the low setting and include an instruction like that one.